Five minutes, the default lifetime of a cached prompt prefix in Claude's prompt caching, is sometimes too short for the gap between requests. Anthropic offers a 1-hour duration for that case, priced as an additional cost, and any platform with prompt caching support has it. A request asks for the extended cache by adding one field, `ttl`, to its `cache_control` definition: `"cache_control": {"type": "ephemeral", "ttl": "1h"}`.